**`CLAUDE_CODE_MCP_STARTUP_WAIT_MS`** is an environment variable that Claude Code, Anthropic's agentic coding tool, added in version 2.1.274. It bounds how long the first turn of a non-interactive session waits for MCP (Model Context Protocol) servers that are still connecting. Setting it to `0` tells Claude Code not to wait for those servers at all.

```bash
export CLAUDE_CODE_MCP_STARTUP_WAIT_MS=0
```